`anthropic.BetaManagedAgentsSessionAsyncToolsEnabledParams` is the empty struct that switches async tools on for a Claude Managed Agents session in the Go SDK. A pointer to it is placed in the `OfEnabled` variant of `anthropic.BetaManagedAgentsSessionAsyncToolsParamsUnion`, and that union is the value of the `AsyncTools` field in the session parameters sent to `client.Beta.Sessions.New`.

```go
asyncOn := anthropic.BetaManagedAgentsSessionAsyncToolsParamsUnion{
    OfEnabled: &anthropic.BetaManagedAgentsSessionAsyncToolsEnabledParams{},
}
// use as AsyncTools: asyncOn in anthropic.BetaSessionNewParams
```